**Preparing to investigate Claude activity: what each integration contributes**

An investigation needs a record of events, a way to search it, and sometimes an account of what data was involved. The Claude Compliance API supplies the raw material. Claude Enterprise organizations get activity feed events (user logins, admin actions, configuration changes) plus conversation content, while Claude Platform customers get activity feed events alone.

| Need | Integration | Contribution |
|---|---|---|
| A searchable record in current systems | Brava Security | Routes the Claude activity feed into the SIEM, data lake, and archive a team already has |
| Collection for detection and incident work | Elastic | Gathers Claude audit and usage activity |
| Monitoring of organizational usage | Daylight Security | Monitors Claude usage for security investigations and compliance purposes |
| Knowledge of what data was shared | Cyberhaven | Runs its data classification engine over chats, files, and projects |

Brava's approach removes the need for custom collectors. The one feed it ingests is searchable for investigation and also powers monitoring, insider risk, retention, and governance.

Elastic's collected data serves three stated purposes: detecting security risks, supporting compliance requirements, and investigating AI-related incidents.

Cyberhaven looks at content, giving enterprise security teams visibility into the data their employees share with Claude. Chats, uploaded files, and projects are the conversation content that the Compliance API provides for Claude Enterprise.

All four vendors publish a setup guide. In a Claude Enterprise organization, the Primary Owner must first enable the Compliance API from Organization settings > API.